Event history in Claude Managed Agents (beta) is kept by the service itself. Events are the messages between an application and the agent, including user turns, tool results and status updates, and they occur within a session, a running agent instance. Besides receiving results as a live stream over server-sent events (SSE), the application can fetch a session's history in full.